Once a Claude Managed Agents session has been created, a Ruby application tells it what to do by building a user turn. The text goes in a block like `{type: "text", text: "Review the auth module"}`. That block sits in a `content` array inside a hash whose `type` is `"user.message"`, and the hash sits in the `events:` array. The method that accepts this structure, with the session ID placed first, is `client.beta.sessions.events.send_`. Open the session's event stream before sending, because it delivers only later events.

```ruby
user_turn = {
  type: "user.message",
  content: [{type: "text", text: "Review the auth module"}]
}

client.beta.sessions.events.send_(session.id, events: [user_turn])
```